**Troubleshooting a pipeline review in Claude Cowork**

These entries cover a weekly sales pipeline review, in which Claude Cowork scores open opportunities and writes a review doc into a working folder on your machine.

**The Sales plugin is not available to add.** If your admin manages plugins and this one has not been made available yet, skip it. A written prompt asking Cowork to score the pipeline, flag at-risk deals and write the doc works with no plugin.

**The scores feel generic.** State the criteria in the prompt, such as stage hygiene, whether a real next step exists, and how long the deal has been in its stage. Cowork then works from your manager's rubric.

**Hygiene is not judged by the team's definitions.** Check that your stage exit criteria are in the working folder. With that file present, Cowork scores hygiene against your definitions.

**The doc does not look like the one the manager expects.** Add last week's review doc to the folder so the new one follows its format. For structure and voice, drop in an example you like, and Cowork matches it.

**The at-risk section takes too long to read.** Limit the length per item with wording such as "say why in one line each."

**Scores came back without a narrative.** Ask for a "manager-ready review doc." That wording directs Cowork to write the story around the numbers alongside the data.

**It is unclear where to start checking the draft.** Include "flag anything you're not confident about" in the prompt, and begin your review with the flagged items.